# Exercises With Solutions: Cache Lifetime and Cache Resets on the Claude API

Prompt caching stores a request prefix for a limited time, its TTL. Cache writes bill at 1.25x with the default duration and 2x with the 1-hour duration; confirm both against current pricing.

**1. A request starts at 10:00, finishes generating at 10:04, and the next starts at 10:50. Which gap matters?**
Fifty minutes. Gaps are measured start to start, since generation time uses up the TTL.

**2. Half of an app's gaps last seconds and half last 90 minutes, averaging about 45. Is the 1-hour duration right?**
The average misleads. The 1-hour duration pays only through misses it prevents, and on gaps beyond an hour it costs more than the default. Decide from the distribution.

**3. Reviewers reply after pauses well short of an hour. What competes with the longer duration?**
A keep-alive request with `max_tokens: 0`, which can be cheaper, more so on models whose cache reads cost least.

**4. Which mid-task changes lose the cache: (a) switching `speed`, (b) changing a task budget, (c) adding a structured-output format, (d) changing `thinking`, (e) explicitly sending the model's default `effort` after omitting it?**
Items (a) to (d). Treat a change to `thinking` or top-level `effort` as starting over. Item (e) is equivalent to leaving the parameter out.

**5. An agent must move to another model. When?**
Caches are per-model, so the switch forfeits the cache. Make it between conversations, or on the first request after a compaction, not the one that triggers it. The same timing suits a top-level `effort` change. Afterward, re-check short prompts, because the minimum cacheable prefix differs by model.